Tools can change in a Claude Opus 5.6 conversation because the application changes them or because an MCP server does, and either can fail the prefix check on content preceding a resent thinking block. For the application's own additions and removals, the append-only route is to make them in a system message and send the platform's beta header, which also retains prompt cache hits. For servers reached through the MCP connector, the answer is a pinned tool list. Both features are in beta.